**Advice column: should a research agent use Claude Mythos 5.2?**

*We are building an agent on Claude Platform that researches a market over several hours and hands back a finished spreadsheet. A colleague says Claude Mythos 5.2 would outperform Claude Fable 5.2. Should we go after it?*

Your colleague is mistaken about the difference. Claude Mythos 5.2 (`claude-mythos-5-2`) and Claude Fable 5.2 (`claude-fable-5-2`) have the same capabilities, and what separates them is who can use them. Mythos 5.2 is available only to organizations verified through Anthropic's verification programs, of which the Cyber Verification Program is one. Fable 5.2 is the most capable Anthropic model that every customer can use.

Your project does resemble the example use cases for Claude Fable 5.2: agent sessions running for hours, multistep deep research, and analysis carried through to a finished document, spreadsheet, or deck. The examples for Claude Opus 5.6 lean toward multihour autonomous coding agents, large-scale refactoring, complex systems engineering, vision-heavy workflows, and computer use.

If the agent already runs on Claude Opus 5.6, there is a clear test for moving up. Run your evals with the effort parameter, which trades intelligence for speed and cost, at `xhigh` or `max`. Results that still miss on demanding reasoning or long-horizon agentic work are the signal to adopt Claude Fable 5.2.

Opus 5.6, Fable 5.2, and Mythos 5.2 all suit the capability-first approach of starting on a highly capable model, and adaptive thinking is always on in each. Look up the target model's breaking changes in the migration guides before porting existing code. Any organization with a zero data retention (ZDR) arrangement should also review that model's data retention requirements before using it.